**`auth_method` on `magic_link_login_succeeded` (Compliance API)**

`auth_method` is an optional field of the `magic_link_login_succeeded` activity, which GET `/v1/compliance/activities` returns when a user has successfully signed in with a magic link email. It gives the method the user used to authenticate. Its value is "magic_link", "unspecified" or null. Activities recorded before the field was introduced may not include it at all.